**Worked example: finding the minimum Claude Code version for a monitored job**

A platform engineer wants to run Claude Code from a TypeScript service and monitor it. She lists her requirements and finds the 2025 release that introduced each one.

*Requirement 1: a TypeScript SDK.* Version 1.0.23 (June 16, 2025) released it, imported as `@anthropic-ai/claude-code`, together with a Python SDK installed by `pip install claude-code-sdk`. Her cost report must read `total_cost_usd`, because 1.0.22 (June 12, 2025) renamed the SDK field from `total_cost`.

*Requirement 2: visibility into sub-tasks in print mode (`-p`).* Messages from sub-tasks started appearing there in 1.0.17 (June 9, 2025), recognizable by their `parent_tool_use_id` property.

*Requirement 3: telemetry.* Claude Code's OpenTelemetry logging gained the `terminal.type` and `language` attributes in 1.0.28 (June 24, 2025) and an Active Time metric in 1.0.39 (July 3, 2025). She also notes that 1.0.8 (June 2, 2025) raised the default interval from 1s to 5s.

*Requirement 4: hooks, the commands tied to events in a session.* Hooks were released in 1.0.38 (June 30, 2025). She wants separate handling for `Stop` and `SubagentStop`, a split made in 1.0.41 (July 3, 2025). That version also enabled an optional timeout for each command and added `hook_event_name` to the hook input.

| Requirement | Latest version involved |
|---|---|
| SDK | 1.0.23 |
| Sub-task messages | 1.0.17 |
| Telemetry | 1.0.39 |
| Hooks | 1.0.41 |

The highest entry is 1.0.41, so that is her minimum version.